Before anything else about a Zoom Meeting SDK problem is examined, the platform and version are pinned down. The possible platform values are these:

`web` | `android` | `ios` | `react-native` | `electron` | `windows` | `macos` | `linux`

Along with the platform, the developer supplies the precise SDK package and its version, adding the Zoom client version where that matters. These are the opening questions of "Meeting SDK Triage Intake (What to Ask First)", which belongs to the Zoom plugin for Claude.